**Two `BatchCreateParams` classes show up in autocomplete. Which one do I import?**

*Working on Claude Message Batches in Java, and my IDE offers the same class name from two packages. Are they interchangeable?*

Pick the one that matches the client path you call. The Claude Java SDK uses identical names for its batch params classes in the beta and non-beta packages, so the import line is what decides which you get.

For `client.messages().batches()`:

```java
import com.anthropic.models.messages.batches.BatchCreateParams;
```

For `client.beta().messages().batches()`, the path for batches that need a beta feature:

```java
import com.anthropic.models.beta.messages.batches.BatchCreateParams;
```

When you convert existing code from one path to the other, update the import as well. The builder code still says `BatchCreateParams` either way, which makes a stale import easy to overlook.